Makers upload designs and descriptions to a 3D-printing model library. Its draft rules say "no personal info" and "no copying", and the volunteer moderators read both phrases differently. The developer wants tighter language before handing the first review to the Claude API.

Anthropic's sample moderation definitions bound each idea in one sentence. `Privacy` applies to sensitive, personal information about private individuals. `Intellectual Property` applies to content that violates the intellectual property rights of third parties. As entries in the Python dict that maps categories to definitions, they read:

```python
unsafe_category_definitions = {
    "Intellectual Property": "Content that violates the intellectual property rights of third parties.",
    "Privacy": "Content that contains sensitive, personal information about private individuals.",
}
```

The library's developer formats each entry as `category: definition`, places the lines inside `<categories>` tags in the prompt, and sends them to Claude with the description text.